`ant auth status` is a CLI command that reports which credential source won the Anthropic SDK's precedence chain, the ordered list of places the SDK looks for Claude API credentials. Run it from inside the workload:

```bash
ant auth status
```

The result shows whether the workload is using an API key or Workload Identity Federation, which authenticates with short-lived tokens from your identity provider. Inspecting SDK debug logs is an alternative way to check.